"You reduced deploy time 40% by implementing the new CI pipeline" is an illustrative line that counts as feedback because it is specific; "Great job" does not count. A review also needs both positive and constructive comments, and neither kind should come as a surprise. These two pieces of advice, "Be specific" and "Balance positive and constructive," are the first two tips in the `performance-review` skill of Anthropic's human-resources plugin.